A check that turns false with no exception after upgrading to v1 of the Claude PHP SDK (Claude API version `2026-10-21`) may be comparing a property you set with an enum case. The property now holds the case's value, so the case no longer matches. Append `->value` to the case, as in `AllowedCaller::DIRECT->value`.

```php
$tool = CodeExecutionTool20250825::with(allowedCallers: [AllowedCaller::DIRECT]);

in_array(AllowedCaller::DIRECT, $tool->allowedCallers, true);        // false in v1
in_array(AllowedCaller::DIRECT->value, $tool->allowedCallers, true); // use this
```